Claude Fable 5.2 targets demanding reasoning and long-horizon agentic work, but it isn't the recommended first choice for most workloads on the Claude API. Begin with the latest Claude Opus model and run your evals on it. If results miss your requirements, try that Claude Opus model at higher effort. Move to Claude Fable 5.2 (`claude-fable-5-2`) when those higher-effort evals still don't meet your requirements.